**Reading the result of an external key update**

After a successful update of a CMEK config through the Claude API, the 200 response body describes the config. The example shows an `id` of `ekey_01SDCCSbTxrXDpWc1phhtcfK`, an `attachment` of `{"type": "attached"}`, the timestamps `created_at` and `updated_at`, the settings `display_name`, `geo` and `provider_config`, a `user_profile_id` of `uprof_01SDCCSbTxrXDpWc1phhtcfK`, and a `type` of `"external_key"`. This body is the `ExternalKey` object returned by the Update External Key endpoint.